**Q: I'm new to the Python Agent SDK. When my agent runs out of turns or hits an API error, what exception should I expect?**

Expect `ResultError`. The Python Agent SDK (`claude-agent-sdk`) raises it when the Claude Code process exits because the run ended with an error result message. A turn-limit error and an API error are both examples of such an ending. A single-shot `query()` call that finishes with an error result raises this exception.

Check your installed version first, because `ResultError` requires Python Agent SDK 0.2.140 or later.

```python
# inside an async function
try:
    async for message in query(prompt="Create a Python web server"):
        print(message)
except ResultError as e:
    print("Run ended with an error result:", e.subtype, e.terminal_reason)
```